One chance is all you get to see the complete secret of a new Claude Compliance API key. It appears when the key is created and is not displayed in full again. Copy it into a secrets manager, and keep it out of source control and out of any SIEM forwarder configuration. You can recognize the value by how it begins: a string starting with `sk-ant-api01-` is a Compliance Access Key, the key type for Claude Enterprise organizations.